A university computing officer, Helen, is preparing Claude Code for a teaching lab. She wants students to get plugins from Anthropic's own marketplace only. Her first attempt set the allowlist to an empty array, which blocked every marketplace source, Anthropic's included.

The setting involved is `strictKnownMarketplaces`, the managed-only key that restricts which plugin marketplace sources users can add and install from. An empty array is a complete lockdown. To admit the official Anthropic marketplace and nothing else, she lists just its repository in `managed-settings.json`:

```json
{
  "strictKnownMarketplaces": [
    { "source": "github", "repo": "anthropics/claude-plugins-official" }
  ]
}
```

One consequence of her first attempt remains. Machines that ran an interactive terminal session under the lockdown won't register the official marketplace by themselves after the change, so they need `claude plugin marketplace add anthropics/claude-plugins-official` or an `extraKnownMarketplaces` entry.